Approving a tool for an agent need not mean approving everything that tool can do. Anthropic's Zero Trust for AI Agents guide gives two examples: a database tool that runs queries but cannot change schemas, and an email tool that reads messages but needs separate authorization to send. Larger enterprise services, Active Directory among them, typically achieve this through role-based access controls (RBAC) applied to the account provisioned for the agent. The guide groups such limits under the term capability restrictions.